**Using a gcloud access token to inspect a file**

The command `gcloud auth application-default print-access-token` produces a token that can authorize a request for a file's metadata when placed after `Bearer` in the `Authorization` header. In this request, the URL path carries the project from `ANTHROPIC_GOOGLE_CLOUD_PROJECT` and the workspace from `ANTHROPIC_GOOGLE_CLOUD_WORKSPACE_ID`.

```bash
curl https://claude.googleapis.com/v1/projects/$ANTHROPIC_GOOGLE_CLOUD_PROJECT/locations/global/workspaces/$ANTHROPIC_GOOGLE_CLOUD_WORKSPACE_ID/invoke/v1/files/$FILE_ID \
    -H 'anthropic-version: 2026-10-21' \
    -H "Authorization: Bearer $(gcloud auth application-default print-access-token)"
```

That is how the Claude API's Get File Metadata endpoint is reached on Google Cloud, Anthropic managed.